`"global"` is the default value of `inference_geo`, the data residency parameter, on Claude Models on Google Cloud (Anthropic managed). A request that should run only in the US sets the other value, and costs 1.1x the price:

```json
{ "inference_geo": "us" }
```

The setting has to appear on each request. It can't be changed once for the whole workspace, because workspace geo settings are read-only on this platform.